**Which event do I send to unpause a session that hit its budget?**

*I figured there must be some "continue" event in Claude Managed Agents, or that a fresh message would wake the session up. What's the right one?*

There isn't one. Nothing you send through `POST /v1/sessions/{id}/events` resumes a session that is paused at its budget cap with `stop_reason: budget_reached`. A `user.message` gets a 400 in that state, and a `user.interrupt` is accepted but ignored.

What you change is the session's budget itself: set it above the consumed list cost, or remove it. Once the platform accepts that update, the paused work picks up automatically. You don't need to follow the update with any event to restart the agent.